**Q: What actually comes back from a tool search? Do I need to look up the matching schemas and feed them to Claude myself?**

You don't. With the Claude API's server-side tool search tool on Claude 4.5 and later models, the API executes the search and reports matches as `tool_reference` blocks, each pointing to a tool in your catalog. By default a search yields at most 5 of them, and the model can adjust that by including a `limit` in its search input. The API then expands each reference into the complete tool definition automatically, using the definitions you already sent in `tools`. From that discovered set, the model picks what fits the task and calls it.